The metaprompt recipe in the Claude Cookbook is a prompt generator notebook. It produces a first draft prompt for developers who don't have one yet, which supplies one of the prerequisites for prompt engineering with Claude. The notebook is `misc/metaprompt.ipynb` in the `anthropics/claude-cookbooks` GitHub repository, and it can be opened in Google Colab.